After an upgrade to Claude Code 2.1.305, an MCP server that was missing from an allowlist may start loading. This affects stdio servers defined in `managed-mcp.json` whose only use of `${VAR}` is within `env`. Putting the server under `deniedMcpServers` keeps it from loading. The cause is a change in that release to what gets filtered by `allowedMcpServers`.